On the Admin keys page of the Claude Console (https://platform.claude.com/keys/admin-keys), an organization admin can create a key of the form `sk-ant-admin01-...`. Reusing it against the Claude Enterprise Analytics API does not work, because keys of this type cannot call that API. What it does authenticate is the part of the Admin API that reports daily Claude Code productivity metrics, the Claude Code Analytics API. This credential is called a Console Admin API key.